**Do I have to press something each time I speak to Claude? Also, I pause a lot when I think. Will it jump in?**

You don't need to press anything for each turn. Claude's voice mode defaults to hands-free mode, in which Claude listens continuously and replies when you finish a thought. It's designed to handle natural pauses without cutting you off, so you can speak at your own pace. Should Claude interrupt anyway, start talking again and it will stop and listen. The main condition is your surroundings: hands-free mode works best somewhere quiet. In noisy places, voice mode's other option, push-to-talk, where you hold a button while speaking, is more reliable.